**Q: What ways does an organization have to govern Claude Desktop extensions, and do I have to pick just one?**

There are four controls over desktop extensions (local MCP servers that members install in Claude Desktop), and you can use them together. Extension management is available on Team and Enterprise plans.

- **Upload**: members can install your organization's extension from the directory in Claude Desktop.
- **Allowlist**: members can install the extensions on your list.
- **Block all**: extensions stop working for accounts in your organization. This one is for Enterprise plans and is in beta.
- **Device keys**: an IT administrator sets these for a computer, to turn off extensions or the directory, or to stop installation of unsigned extensions.

Each control has limits. For example, the allowlist alone shouldn't be relied on to control what runs on a computer.